A language-tutoring app runs each lesson as a long conversation with a Claude agent. Its developer treats finished lessons as disposable: when her server hears that a lesson has paused, it shows the student a recap and drops its own record. She assumed that the conversation vanished on the platform side too.

In Claude Managed Agents (beta, header `managed-agents-2026-04-01`, on the Claude API and Claude Platform on AWS), each lesson is a session, a long-running interaction with an agent. Sessions are stateful resources, and their transcripts persist until the developer deletes them. Removing the app's local record leaves the transcript in place.

Her handler receives the `session.status_idled` webhook, which means the agent awaits input, and fetches the session by `data.id` with a `GET` call. To clear out old lessons, she must also delete them herself, so she keeps each session ID until that cleanup is done.